Reacting to a clicked button, processing submitted form data, defining a custom command, or letting someone pick a channel or member from a dropdown are all treated as Zoom Chatbot API work in the Zoom plugin's chat guidance. Each has its own example file: `examples/button-actions.md`, `examples/form-submissions.md`, `examples/slash-commands.md` and `examples/dropdown-selects.md`. The Zoom Team Chat skill, `build-zoom-team-chat-app`, lists them together as the interactive features of that API.